Keeping an API key available to an agent from one session to the next sounds like a job for persistent memory, but in Claude Managed Agents it is not. Text saved in a memory store (public beta) comes back exactly as written in the context of each later session that mounts that store. A single write of a key, token or other credential would thus be repeated again and again. Secrets go in a vault instead, as `environment_variable` credentials.